Task hold-out for the final re-run is conditional in a measured latency search, which weighs many latency changes to a Claude API workload on an eval. Tasks are set aside only if both sets, the one searched on and the one held back, keep enough tasks for the chosen percentile. When that condition isn't met, the final re-run is a fresh pass over the same tasks, and the report states this.